With adaptive thinking (`thinking: {type: "adaptive"}`) on, two things increase how much Claude reasons: a higher effort level and a more complex query. An easier query can get a direct answer, though the frequency of direct answers differs from model to model. Claude Fable 5.2 and Claude Mythos 5.2 illustrate the variation, since at `high` effort and above they think before almost every reply. Adaptive thinking is supported on Claude 4.6 and later models and Claude Mythos Preview.